A ski resort uses Claude to write its morning snow reports, and the developer grades each draft for accuracy and tone. Every weather scenario is run twice per prompt version, and the grades sit in loose CSV rows.

The hillclimb state schema v2 has a place for them. It defines `state.json`, the file an adapter builds from a run directory and hands to the renderer that produces `report.html`. One attempt (a rep) by one variant on one case becomes a `RepResult`. Grades go in `scores`, which maps each metric id to a number. No other `RepResult` field lacks an optional marker, so each CSV row can shrink to this:

```json
"results": {
  "baseline": [
    { "scores": { "accuracy": 1, "tone": 7 } },
    { "scores": { "accuracy": 0, "tone": 8 } }
  ]
}
```

The keys match the `id` values declared in the top-level `metrics` array.